**Building a retirement timeline: what are the dates for the first-generation Claude models?**

*I'm putting together an internal history of Claude API model retirements. I have a note saying Claude 1 and Claude Instant were shut off in September 2024. Correct?*

September 2024 is the announcement, not the shutdown. Anthropic notified developers using Claude 1 and Claude Instant of the upcoming retirements on September 4, 2024. The models were then retired on November 6, 2024, so your timeline needs both entries. "Retired" means a model can no longer be used and requests to it fail. These dates cover Anthropic-operated platforms such as the Claude API. Partner-operated platforms, namely Amazon Bedrock and Claude Models on Google Cloud (Google managed), set their own retirement schedules.